**Task budget arithmetic for a `bash` audit loop**

The task budget in Anthropic's worked example is `task_budget: {type: "tokens", total: 100000}`, applied to a loop with a single `bash` tool (Claude API beta, header `task-budgets-2026-03-13`). The token counts are illustrative.

| Request | Counted against budget | `remaining` after |
| --- | --- | --- |
| 1 | 5,000 (thinking + `tool_use`) | ~95,000 |
| 2 | 6,800 (2,800 tool result + 4,000 thinking and tool call) | ~88,200 |
| 3 | 7,200 (1,200 tool result + 6,000 final report) | ~81,000 |

Each row subtracts only the new tool output and newly generated tokens.